Lucía, a product manager for a remote-coaching app, has to tell her stakeholders what changed in the Zoom video kit her Android developers just downloaded. She asks an engineer to send over the detailed release notes from the archive, and he reports that he can't find any.

This gap is recorded in the Zoom plugin for Claude, which is partner-built and lives in the GitHub repository anthropics/knowledge-work-plugins. Its Android versioning reference, based on `zoom-video-sdk-android-2.5.0.zip`, lists it under "Contradictions or drift to watch": "Changelog points to external support portal pages, not in-package detailed notes."

The changelog in the Zoom Video SDK for Android package works as a pointer, then, and detailed notes are not bundled with it. To write her summary, Lucía needs to follow the changelog out to the external support portal pages it refers to.